After an acquisition, Marcus looks after two engineering groups that sign in through different company login systems. He hoped to put both groups' Claude organizations under one shared setup while each kept its own login system.

Whether that works depends on the parent organization, the entity that stores single sign-on (SSO) settings for linked Claude and Claude Console organizations. Each parent organization can be linked to only one Identity Provider (IdP), so every organization under it must be managed through that same IdP. One exception exists: a parent that is enrolled in Centralized Management and has a Claude Enterprise organization or an eligible Claude Platform organization is not held to the single-IdP limit. Unless Marcus's parent meets both of those conditions, he has to manage both groups through one IdP to keep them under the same parent.